**Machine and user-level configuration profiles on macOS**

A machine profile is a computer-level configuration profile on a Mac. In a breaking change, Claude Desktop v6.6395.0 (2026-11-17) on macOS began to ignore a user-level configuration profile wherever a machine profile exists. Administrators were told to move any settings they still needed, retention periods included, into the machine profile before updating. After the update, the diagnostic report lists the settings that were lost.